When a request to Claude Code concerns one particular file or folder, you can point at it directly in the prompt. Write its path with an `@` in front. A directory reference looks like this, using the folder where teams define custom skills:

```
Explain what is in @.claude/skills
```

The same `@` plus path form works for a single file. Press `?` in a session to check the shortcuts for your terminal or IDE, since they can differ slightly.